**Q: We're an IT services firm, and I've been following Anthropic's partner news for a while. When did a reseller option show up for partners?**

Anthropic introduced it in an article dated Dec 14, 2026, titled "Introducing the reseller program for the Claude Partner Network" and listed on its Claude enterprise announcements page. As the title says, the reseller program is for the Claude Partner Network. The network itself already existed by then: an earlier Anthropic article, dated Oct 21, 2026, reported that HCLTech had joined the Claude Partner Network as a Global Premier partner.